**Glossary: terms used in Claude content moderation**

These terms come from Anthropic's Python examples and cost estimate for moderating user posts with the Claude API.

**Binary verdict.** A yes-or-no decision. The example function `moderate_message(message, unsafe_categories)` asks Claude for a Boolean `"violation"` field.

**Classification recipe.** A Claude Cookbook recipe whose techniques measure how accurately a prompt sorts inputs into classes. Moderating content is a classification problem, so those techniques also measure the accuracy of a moderation prompt.

**Flag rate.** The share of posts judged to need moderation. Anthropic's cost estimate for a social media platform sets it at 3%.

**Graded verdict.** A number in place of yes or no. The example function `assess_risk_level(message, unsafe_categories)` takes the same two arguments as the binary version and asks for a numeric `"risk_level"` field.

**MTok.** One million tokens. The estimate assumes 1B posts a month at 100 characters each and 1 token per 3.5 characters, which comes to 28,600 MTok of input. Fifty output tokens for each flagged post come to 1,500 MTok of output. The figures rest on Anthropic's batch processing moderation prompt, and actual costs might not match them.

**Risk level.** One of four values that the `assess_risk_level` prompt defines in its own text: 0 is no risk, 1 is low, 2 is medium and 3 is high. The prompt ties the score to confidence: "Assign a risk level based on your confidence that the user's message should be moderated based on the defined unsafe categories".

**Unsafe categories.** The developer's list of content types to catch, such as "Hate" or "Self-Harm". Both example functions receive this list together with the message.